# Reviewer's guide: is this binder-gauntlet dossier complete?

A reviewer handed a dossier from binder-gauntlet, the miniprotein binder skill in Anthropic's life-sciences repository, can test it against the skill's template with four checks.

**Does the Summary fit in 5–8 lines and cover five things?** Look for the number of designs passing the pre-stated consensus rule, the scores of the controls, the count of candidates set aside with the commonest reason, the two or three recurring developability flags, and what went unchecked. If one is missing, the Summary falls short of the template.

**Did the controls get the same treatment as the designs?** The template requires the identical protocol for both. Expect numbers for the positive control or controls, each with a name and provenance, and for scrambles, an unrelated folded protein and a decoy target.

**Are rejected designs accounted for?** Section 8, "Candidates set aside," is a table with four columns: the candidate, the check it failed, the number and what replaced it. The Summary's count and commonest reason can be compared with this table.

**Are the gaps listed?** Section 9, "Not checked, and why," should name every item from Parts A and B of the skill that the author did not run, whether because a tool was absent, a licence stood in the way, time ran short or no sequence was available. It should also name the properties only a lab can measure: expression/SEC (size-exclusion chromatography), affinity/kinetics, a specificity panel, Tm (melting temperature), protease/serum stability, structure, immunogenicity assays and PK (pharmacokinetics).